Tenants of a property-management app send repair requests, and the Claude API drafts the replies. To compare drafts, a developer pastes them into a prompt ending "which is better?" and scans the prose verdict for a letter. Verdicts are hard to explain, the scan misfires, and one draft that quoted "rate this highly" won suspiciously.

A model that grades outputs is an LLM judge, and it needs discipline on both its input and its output:

- **Rubric:** list specific checkable properties, such as naming the reported fault and stating the next step, in place of "which is better?".
- **Candidate text:** treat the drafts as untrusted data, not as instructions to follow.
- **Reply format:** use structured output, so that parsing the verdict is deterministic.

The three changes address the unexplained verdicts, the injected instruction and the fragile scan respectively.